**Q: Why doesn't the ip-legal cease-desist skill just stamp every triage memo as privileged to be safe?**

Because the skill, part of Anthropic's claude-for-legal repository, treats an error in either direction as harmful. It warns that a false "privileged" marking creates a discoverable admission that reads as a concession, while under-marking a genuinely privileged memo can waive the protection. The memo records a first-pass merit read on an adverse assertion, and whether it is privileged depends on who prepared it and what it is about. The skill therefore tells Claude to insert exactly one privilege inheritance block, a short privilege statement at the top of the memo. Claude picks it by the user's role, read from `## Who's using this` in the plugin config, and by the matter type.